**Tines' Amazon Bedrock integration**

Tines integrated Claude into its workflow automation platform through Amazon Bedrock, and Product lead Stephen O'Brien described the result in Anthropic's case study. "Amazon Bedrock made integration straightforward from a technical, security, and infrastructure perspective," he said. He added, "We love that it didn't expand our risk envelope." The case study presents the integration as having validated Tines' choice of Claude.